Pricing for Claude Fable 5.2 and Claude Mythos 5.2 is lower than for Claude Fable 5.1 and Claude Mythos 5.1 in all three of these categories. Prices are in USD per million tokens.

| Token type | Claude Fable 5.2 and Claude Mythos 5.2 | Claude Fable 5.1 and Claude Mythos 5.1 |
| --- | --- | --- |
| Input | $8 | $10 |
| Output | $40 | $50 |
| Prompt cache read | $0.20 | $0.25 |